An audiobook publisher batch-normalizes chapter volume with a slow script that prints one line per file. The developer hopes Claude can notice a clipping warning on chapter three and stop the job right then.

That design does not fit Claude's bash tool (`bash_20250124`), which has no streaming of command output. Claude replies with a `tool_use` block naming a command, and the application runs it. What the command printed reaches Claude only when the application returns a `tool_result` in its next request:

```json
{
  "role": "user",
  "content": [
    {
      "type": "tool_result",
      "tool_use_id": "toolu_01A09q90qw90lq917835lq9",
      "content": "chapter03: clipping warning"
    }
  ]
}
```

For earlier checkpoints, the developer can have the job run as shorter commands, perhaps one chapter per call. Each `tool_result` then gives Claude a chance to read the output before requesting the next command.